An app with a slider that passes a sampling value through to the model will run into trouble on Claude Sonnet 5.5. If the slider's value goes out in the request as `temperature`, the call comes back with a 400 error. Switching the slider to `top_p` or `top_k` does not help, since Claude Sonnet 5.5 answers either of those with the same status. For this model, all three parameters have to be left out.